**On Claude Platform on AWS, a user profile shows `unrestricted` with an empty actions list. Safe to conclude Anthropic hasn't restricted or banned it?**

No. On Claude Platform on AWS, the enforcement fields can't be relied on to report actions, meaning restrictions or bans on a user profile. A profile there can show an open action, but it can also show `enforcement_status` as `unrestricted` and an empty `enforcement_actions` while an action is open.

A clean-looking profile on that platform doesn't rule out enforcement. If you ask Anthropic about a refused request, include its request ID and the user profile's ID.